**Reply to a department head who asked for a separate Claude budget**

Subject: Re: capping the research group's Claude spend

You asked whether a workspace limit would keep the research group within budget on Claude Models on Google Cloud (Anthropic managed). It wouldn't, at least not alone. Access comes from IAM roles, and a role granted on the Google Cloud project lets the group use every workspace in that project, including those the limit doesn't cover.

The Claude Console's spend limits line up with three scopes:

1. **Whole organization:** the **Monthly spend limit** setting.
2. **One workspace:** a workspace limit, available for any workspace except the Default Workspace.
3. **One team:** a Google Cloud project of its own, with a limit on that project's Anthropic organization.

The research group is the third case. Account setup creates a new Anthropic organization for a project, and each project that calls the API needs two services enabled:

```bash
gcloud services enable claude.googleapis.com \
  anthropic-managed-claude.cloudpartnerservices.goog \
  --project=my-project-id
```

Replace `my-project-id` with the new project's ID. Once the organization is activated, we set its limit in the Console.

On your second question, no Anthropic invoice will arrive for you to route. Charges for this offering run through Google Cloud Marketplace and show up on the Google Cloud bill. If your finance contact is tracking a Google Cloud spend commitment, the usage counts toward it as other Marketplace purchases do.